An employment lawyer helping on an acquisition needs the legal test for whether the target's contractors should count as employees, but the firm's research database returns almost nothing. The diligence-issue-extraction skill in Anthropic's corporate-legal plugin has a "No silent supplement" rule for this. When the configured legal research tool returns few or no results for a legal basis that a finding needs, Claude is told to report what was found and stop, and not to fill the gap from web search or model knowledge without asking. It states how many results came back, notes that coverage appears thin, and offers four options: broaden the query, try a different research tool, search the web with results tagged `[web search — verify]`, or flag as unverified and stop. The skill's reason is that a lawyer decides whether to accept lower-confidence sources.